**`listBatchJobFiles`**

`listBatchJobFiles` is the operation ID of the Zoom AI Services API call that lists the files of a batch Scribe job. It uses the GET method, and the job is identified by the `{jobId}` placeholder in the path. The operation appears under the Scribe tag in the AI Services reference of the Zoom plugin, a partner-built Claude plugin in Anthropic's knowledge-work-plugins repository.

```
GET /aiservices/scribe/jobs/{jobId}/files
```